Switching an agent from Claude Opus 4.8 to Claude Sonnet 5.6 does not change whether reasoning from earlier in an unfinished tool loop stays in the context. It stays, on those two models and on all the others. Claude is continuing the same response after each tool result, so it needs the reasoning that led to the call. On the Claude API this retained material is the current turn's thinking blocks, and the turn lasts until Claude delivers its full response. Retained thinking is billed as input.